**I assumed users have to pick an MCP tool from a menu before anything runs. Doesn't the protocol require that?**

It doesn't. Under Model Context Protocol (MCP) version 2026-07-28, tools are designed to be model-controlled. That term means the language model itself can discover tools and invoke them automatically, guided by its understanding of the context and by what the user has asked for. The protocol also mandates no specific user interaction model, so an implementation may surface tools through whatever interface pattern suits it. One caveat applies regardless of design: for trust, safety and security, MCP says a human SHOULD always be in the loop and able to deny a tool invocation.